A founder of a real-estate listing service wants Claude to write property descriptions and must give investors a monthly cost estimate. His spreadsheet uses rates that a friend quoted months ago, and he cannot tell whether they still hold.

Current Claude API prices are published on the Claude Platform Pricing page. It states pricing per million tokens, the units in which text is counted, for both input and output. He can pull the page as Markdown, since its URL ends in `.md`:

```bash
curl https://platform.claude.com/docs/en/about-claude/pricing.md
```

For the estimate, he should keep two lines in the spreadsheet: one for input tokens, such as the listing data he sends, and one for output tokens, the descriptions that come back. Each monthly token total, expressed in millions, is multiplied by the matching rate from the page.